**Building the device-code flow for our Claude Desktop bootstrap server. Can I just return our identity provider's own activation link?**

No. Both `verification_uri` and `verification_uri_complete` have to share the origin of `bootstrapUrl`, the address of the endpoint that returns each user's configuration. Federate to the upstream provider from behind your own pages instead of handing its URL to the app.

A `POST` to your `device_authorization_endpoint` returns six fields:

```json
{
  "device_code": "EXAMPLE-DEVICE-CODE-OPAQUE-TO-CLIENT",
  "user_code": "ABCD-EFGH",
  "verification_uri": "https://YOUR_BOOTSTRAP_HOST/activate",
  "verification_uri_complete": "https://YOUR_BOOTSTRAP_HOST/activate?user_code=ABCD-EFGH",
  "interval": 5,
  "expires_in": 600
}
```

Claude Desktop takes that response, opens the verification URL in the user's browser, and displays the user code.